A developer who wants a list of Zoom QSS API endpoints that matches Zoom's official definition needs an inventory drawn from the Zoom API Hub OpenAPI document. The partner-built Zoom plugin for Claude, in the anthropics/knowledge-work-plugins repository on GitHub, includes one. Each method and path in it was generated from the API Hub `paths` object, and the file describes itself as the authoritative endpoint inventory for QSS. Within the plugin, it is found at `skills/rest-api/references/qss.md`.